# Launch checklist: an internal gateway in front of the Claude API

An internal gateway forwards requests from several teams to the first-party Claude API and interprets the errors that come back. Confirm each item before opening it to traffic.

**Request size**

- [ ] Size checks are set per endpoint: 128 MB for Messages, 128 MB for Token Counting, 256 MB for Batch, and 500 MB for Files.
- [ ] The configuration labels these as first-party limits. A route to another platform takes its limits from the API overview.

**Error parsing**

- [ ] The parser expects JSON in this shape and relies on `error.type` and `error.message`, which are always present:

```json
{
  "type": "error",
  "error": {
    "type": "not_found_error",
    "message": "The requested resource could not be found."
  },
  "request_id": "req_011CSHoEeqs5C35K2UUqR7Fy"
}
```

- [ ] Logs record `request_id`, which supports tracking and debugging.
- [ ] `error.details.error_code` is treated as optional, since only some errors carry it.

**Forward compatibility**

- [ ] An unknown `type` does not crash the parser. The API versioning policy permits new `type` values and expanded values in the error objects.
- [ ] An absent or unrecognized code falls through to handling by `type` or HTTP status. More codes can be added, and `ErrorDetails` in the API reference holds the full list.

**429 handling**

- [ ] No rule inspects message text to detect the monthly spend cap. On APIs that omit the spend-cap code, Claude Managed Agents among them, the message alone separates that cause from a rate limit, and it should not be matched in code.
- [ ] Retries after a 429 stop at a fixed count, because a spend-cap 429 fails repeatedly until access resumes.